**Worked Example: Scoring a Claude Support Pilot on Business Impact**

Suppose an insurer pilots a chatbot built on the Claude API and logs 200 conversations. All pilot results below are hypothetical; the targets are Anthropic's suggested benchmarks. Before building, the developers and the support team agreed on measurable criteria for both task performance and business impact. Here they score four business measures and one related task measure.

**Deflection rate** is the share of inquiries the chatbot handles successfully with no human stepping in. The bot resolved 150 of 200, or 75 percent, which falls inside the typical 70–80 percent goal. That range depends on inquiry complexity.

**Average handle time (AHT)** is the mean time to resolve an inquiry. The bot averaged 4 minutes and human agents averaged 7. The general aim is to come in below human agents, so this passes.

**Sentiment maintenance** compares sentiment analysis readings taken at the start and the end of each conversation. Sentiment held or rose in 172 conversations, or 86 percent. The goal is 90 percent, so this misses.

**Customer satisfaction (CSAT)** usually comes from post-interaction surveys. The pilot scored 4.2 out of 5 against a goal of 4 or higher.

**Escalation efficiency** is the task measure, and it captures whether Claude recognizes that a query needs a person and escalates it appropriately. Of 50 conversations that needed a human, 46 were correctly escalated and 4 were not, giving 92 percent against a target of 95 percent or higher.

The team leaves with two items to work on: sentiment and missed escalations.